The chat box in a genealogy app greys out whenever its agent is searching parish records. The developer disabled it on purpose and queues anything the user types until the session goes idle, which can take many minutes.

That queue isn't needed in a Claude Managed Agents session with async tools (beta, header `managed-agents-2026-04-01`). The client can send a `user.message` event while the agent's tool calls are still open, without waiting for idle. The API also accepts a `user.message` at `requires_action`. So when the user types "also check the spelling Kowalsky", the app can forward it right away.

The app should keep its error handling on the send path, because the API still rejects a message in a few cases.